It is Marcus's turn to arrange the team meeting for March 1, 2027, and the colleague who usually does it is on leave. He knows the request is stored on the company's MCP server, connected to Claude Code under the name `rooms`, but he has never sent it.

The stored request is an MCP prompt, a saved message that Claude Code lists among its commands. Marcus types `/` and finds `/rooms:book_team_meeting (MCP)`. He picks it with the Tab key, which fills in the prompt's full name. He then types the argument's value, the date, and presses Enter:

```plaintext
/mcp__rooms__book_team_meeting 2027-03-01
```

Claude gets the whole saved message with the date in place. The date matters: if Marcus leaves it out, Claude Code doesn't run the prompt. A value that contains a space needs quotes around it.